A new logo has sent a knitting-pattern marketplace's Claude account login back to Anthropic for another look. The developer remembers that one return address, registered before launch, belongs to an outside authentication vendor and was never verified. Will the review now demand DNS access she doesn't have?

No. Under the domain rules of Sign in with Claude, a beta feature, redirect URIs that are already registered on the OAuth app need no proof during a review. The vendor's address can stay as it is.

The requirement lands elsewhere if she edits redirect URIs while the review runs. The homepage must be on a proven domain for any such change. Each newly added URI must be on a proven domain too, unless it's local: `localhost`, `127.0.0.1`, or `[::1]`. A second address on the vendor's unproven domain wouldn't qualify.